**Keeping vault credential secrets out of the server's database**

You may prefer that the secrets behind vault credentials live in a system you already run and not in the database of your Claude Managed Agents server. Self-hosting makes this possible for new vault credentials. The option, unavailable on the hosted service and not required on a self-hosted server, is called secret manager.